Suppose a team wants a code-review agent on Claude Managed Agents, running `claude-opus-5-6` with no web search or web fetch, and keeps its definition in Terraform. The client application has to be ready to approve or deny tool calls, because the `auto` permission policy can pause a call until it does. In the beta `anthropics/anthropic` provider, the resource type for this definition is `anthropic_beta_agent`.

```hcl
resource "anthropic_beta_agent" "reviewer" {
  name  = "Code Reviewer"
  model = { id = "claude-opus-5-6" }
  tools = [{
    agent_toolset_20260401 = {
      default_config = { permission_policy = { auto = {} } }
      configs = [
        { web_search = { enabled = false } },
        { web_fetch = { enabled = false } },
      ]
    }
  }]
}
```